**Worked Example: Matching Market Questions to Gemini MCP Tools**

The Gemini MCP plugin gives Claude a single connection to the Gemini digital-asset exchange's public market data in real time. Its marketplace listing says that a user can ask a natural-language question and get grounded answers drawn straight from Gemini's APIs, with no copy-pasting, custom scripts or manual data wrangling. The questions below show which listed tools are named for each kind of data.

A user begins, "Which markets does Gemini list, and what are prices now?" Live prices are part of the plugin's coverage, and the matching names are `gemini_list_symbols`, `gemini_get_symbol_details` and `gemini_list_prices`.

Next comes, "Show me the ticker and the order book for one of them." The plugin has two ticker tools, `gemini_get_ticker` and `gemini_get_ticker_v1`, and one order-book tool, `gemini_get_order_book`.

The user then asks how the price has moved and what has traded. Candles, which summarize price movement over a period, correspond to `gemini_list_candles` and `gemini_list_derivative_candles`. Trade history corresponds to `gemini_list_market_trades`. The plugin's market data spans spot and derivatives.

A last question changes subject: "What prediction-market events are on Gemini?" The plugin also reaches the exchange's prediction-market events and their tradable contracts, and it offers `gemini_list_prediction_events` and `gemini_get_prediction_event` for this area.

All four questions concern the exchange's markets and events rather than the user's own account, and all four go through the same plugin connection.